Most summaries in a sailing-route planner go through, but some requests are refused. The agent looks up tides and wind with tools, and the refusals happen when the batch of old messages ends just after Claude has asked for a tide lookup.

The cause is where the history is cut. Keep-tail compaction on the Claude API (beta, header `compact-2026-09-04`, on supported models such as `claude-opus-5-5`) summarizes the messages before a cut point that the developer picks and keeps the rest word for word. When the messages sent for compaction end in an `assistant` turn whose tool call has no result yet, the API rejects the compaction request.

The cut has to fall where no tool call is left open. The planner can move it later, so the tide call and its result are both summarized, or earlier, so both are kept. Either way the pair stays on one side.